Which cost-saving changes are worth making in a Claude API application depends on how that workload spends its tokens, so the spending has to be profiled first. A team without access to usage reports can estimate the profile from its code. Real numbers are better than estimates, however, and an organization with the right access should pull them from the reporting interface built for this purpose, the Usage and Cost Analytics API.